After moving an inventory agent to a Microsoft Foundry deployment hosted on Azure, Samir sees every tool definition arrive in the context at the start of each run. He sets a variable to force on-demand loading, redeploys, and nothing changes.

Tool search in the Claude Agent SDK, which normally withholds tool definitions until the agent searches for them, isn't supported on Microsoft Foundry deployments hosted on Azure. These deployments reject it server-side. The SDK detects the rejection and loads tool definitions upfront for that deployment, which is why the agent keeps its tools.

The `ENABLE_TOOL_SEARCH` environment variable can't override this, whether it is set to `true` or any other value, because the rejection comes from the deployment itself. Samir can stop adjusting the variable and plan for his tool definitions to occupy context on that deployment.